**Long conversations with Claude: which supports travel between platforms**

An application that holds long conversations with Claude leans on several features at once, and their availability differs across the first-party Claude API, Claude Platform on AWS, Amazon Bedrock, Google Cloud Vertex AI and Microsoft Foundry.

The foundation is uniform. Messages, streaming, tool use, PDF input, citations, search results content blocks and 1M context windows are generally available (GA) on all five. So are adaptive thinking, effort and extended thinking. Token counting is GA everywhere as well, although it is unconfirmed for Claude Fable 5.2 and Claude Mythos 5.2 on Bedrock.

Prompt caching is the next layer. Both the 5-minute and the 1-hour cache are GA on all five platforms, and so is automatic prompt caching. One endpoint is an exception: Bedrock's `bedrock-runtime` returns a 400 for top-level `cache_control`, so requests sent there need explicit cache breakpoints.

Compaction and context editing reach all five platforms too, but in beta. For Claude Fable 5.2 and Claude Mythos 5.2 on Bedrock, Anthropic's docs list no on-demand, background or keep-tail compaction, so a design should not depend on those modes there. Async tools are GA on every platform and apply to custom tools only.

Message threads have the narrowest reach of the group. The beta, `message-threads-2026-08-12`, runs on the Claude API, Claude Platform on AWS and Foundry, and neither Bedrock nor Vertex AI supports it. Server-side `fallbacks` used with a thread are documented only for the Claude API. A chat product that must run on Vertex AI therefore cannot be built on threads, though caching, compaction and context editing remain open to it.